**I'm new to MCP and built a server whose tools need a bit of explaining. Is there somewhere to tell the model how to use them, in plain words?**

Yes. In SEP-2575, the Model Context Protocol proposal created 2025-06-18 for stateless MCP, the result of the `server/discover` RPC has an optional string field called `instructions`. It holds natural language guidance describing how to use your server and its features.

The client decides what to do with that text. It can use it to give a large language model a better understanding of the available tools, and adding it to the system prompt is one way to do so. Because SEP-2575 is kept as a historical record of the accepted design, verify the field in the current MCP specification.